The effort level in Claude Code tells the selected model how many resources to spend on the task described in a prompt. At the lowest level, the model tries to meet the prompt's objectives with as few resources as possible, which means fewer tool calls, fewer tokens and less work overall. At the maximum level, the model receives the opposite signal: it can and should draw on as many resources as it needs to complete those objectives.